A dictionary publisher stores pronunciation recordings in Git and has an agent rename and reorganize them. Clones and pushes succeed all morning, and then every Git request comes back as `403`. The token is unchanged and still valid.

One cause to check on a self-hosted Claude Managed Agents server is `git.max_session_transfer_bytes`. The setting caps the Git traffic, uploads and downloads combined, that one server carries for one session, and it defaults to `8589934592` bytes (8 GiB). When the session reaches the limit, the server refuses its next Git requests with a `403`.

The count isn't a lifetime total. It restarts at zero each time a sandbox picks up the session, which explains why the same session may be able to use Git again later.

For recordings of this size, the publisher can raise the value in the settings file, or set `0` for no limit, and then restart the server.